**I assumed Claude API refusals are free, so I filter them out of our cost analysis. Any problem with that?**

There is: some refusals are billed. A refusal is a response that ends with `stop_reason: "refusal"`, and dropping all of them from the analysis can hide real spend.

Work out what share of your responses end that way. If the share is meaningful, size refusals as their own line item in the cost profile. Token counts alone won't surface this cost, so you need to look at the stop reason on responses. Because only some refusals are billed, check current documentation on the `refusal` stop reason before putting a figure on that line.